**What thinking modes can a Claude model accept, and how do I check?**

*I thought thinking was simply on with a token budget or off. Is that still all there is?*

There are four types. The Claude API's beta Models API (`GET /v1/models`) lists them under `capabilities.thinking.types`, each with a `supported` boolean for the model in question:

- `adaptive`: the model decides whether to think and how much.
- `enabled`: extended thinking, where the caller sets `budget_tokens`.
- `disabled`: thinking is turned off.
- `between_tools`: thinking is turned off, and any short progress updates the model writes between tool calls are returned as thinking blocks.

The two modes you had in mind are `enabled` and `disabled`. Overall thinking support is given one level up, in `capabilities.thinking.supported`.